A backup holds no environment key that was created after it was taken. For self-hosted Claude Managed Agents on Kubernetes, this gap surfaces after a restore: the servers start, a Job then checks every environment's key against the restored database, and the Job fails on the missing key. What you see from outside is ready servers alongside a failed `helm upgrade`, which is the signal to check whether an environment key has to be replaced.